You have checked the thinking blocks, the token usage and the model's accepted thinking types, and the Claude API still rejects the request. The next step is to ask support for help. Copy the error message from start to finish, without trimming it. Then take one value from the headers of the response that showed the problem and send it along: the `request-id`.